After a product launch, Olu is tidying up what Claude can use in `#launch-room`. He removed a plugin easily, but the rows for a connected service and a code repository offer nothing to click for removal.

That is how the **Claude's access** table in Claude Tag works. The table is on the channel's page, opened from the **Channels** tab at `claude.ai/admin-settings/claude-tag`, and removal depends on the kind of item:

- A plugin, skill or domain whose row reads **Added here** is removed through the row's menu.
- A connector row has no menu. Olu selects the row to open the connector's page and changes where it applies under **Assign access**.
- A repository row has no menu either. Where a repository applies is handled through Claude Tag's GitHub access configuration.